# Memo: moving the summarizer service from a workspace API key to federation

**To:** Infrastructure team
**Subject:** What changes for Claude API access under Workload Identity Federation

The summarizer currently calls the Claude API with a workspace API key. We plan to switch it to Workload Identity Federation, where it exchanges a JWT from our identity provider for a short-lived Anthropic access token.

**What we must create first.** Federation cannot work until three resources are configured in the Claude Console, by someone with the admin role in our Anthropic organization:

1. A service account (`svac_...`), the identity the summarizer will act as.
2. A federation issuer (`fdis_...`), which registers our identity provider.
3. A federation rule (`fdrl_...`), which ties the two together.

Combined, they say that tokens signed by a given issuer, carrying claims of a given shape, may act as a given service account.

**What changes.** The API key we use today is itself the credential. A service account is an identity that has credentials. Once each workload authenticates as a named service account, auditing which workload acted as which account becomes easier.

**What stays the same: access.** A rule's OAuth `scope` defaults to `workspace:developer`, and that scope grants the same access as a workspace API key. Leaving the default in place therefore neither widens nor narrows what the summarizer can do. One caution for anyone who finds an existing rule to reuse: some products lock the scope on rules created from their own flow. Rules made by the MCP tunnels create-tunnel modal, for example, carry `workspace:manage_tunnels`.

**What stays the same: limits and reporting.** A federated token is subject to the rate limits of its workspace, and its usage is attributed to that workspace, exactly as with an API key.